A moving-company quote assistant has one error handler for customer removals on Claude Platform: anything other than success opens a ticket. Many of those tickets need no human, because the status code from `DELETE /v1/user_profiles/{id}` says what to do next. The call deletes a user profile, the Claude API's record for one end customer.

After a server error, retry the delete. If that retry returns `404`, the first attempt went through, and the job can record the profile as deleted.

A `400` needs its message read. The API returns it when the profile is attached to a workspace that hasn't been archived, and the delete stays refused until every such workspace is archived, an irreversible step. The message can also give a time to wait, in which case the job should pause that long and retry.